The connection check of a Claude Enterprise MCP tunnel passes on Helm when three signs are present: each gateway pod shows `2/2` under `READY`, the `relay authenticated` lines list your route names, and no `at capacity` line appears. Docker Compose uses the two log signs, read with this command from the install's deployment directory:

```bash
docker compose logs tunnel-client | grep -E "relay authenticated|at capacity"
```

A pass doesn't prove a current connection or a correct domain and certificate. Research preview tunnels need release 3.0.0 or later.